**Checking from a terminal which models the Claude API offers**

To see which models can be used, a developer with an API key stored in `ANTHROPIC_API_KEY` can run one shell command:

```bash
curl https://api.anthropic.com/v1/models \
    -H 'anthropic-version: 2026-10-21' \
    -H "Authorization: Bearer $ANTHROPIC_API_KEY"
```

The key travels after the word `Bearer` in the `Authorization` header, and the other header sets the API version to `2026-10-21`. With no query parameters, the reply holds up to 20 `active` and `deprecated` models. This is the List Models operation, `GET /v1/models`, from the beta part of the Claude API reference.